An app built on the TypeScript Agent SDK can receive user turns back on the message stream as replays, typed `SDKUserMessageReplay`. Two groups of turns are included. One is the messages the app itself sends, provided they don't set `isSynthetic: true`. The other is turns with an `origin` of kind `peer` or `channel`. To get this behavior, set the `extraArgs` option to an object containing `replay-user-messages`:

```typescript
const options = {
  extraArgs: { "replay-user-messages": null },
};
```